**The inner TLS handshake and the registered CA**

The inner TLS handshake is the reason an MCP tunnel on Claude Platform (research preview) has a certificate authority (CA) and a server certificate of its own. The proxy serves plain WebSocket on `:8080`, and the handshake happens within that WebSocket stream, using those certificates. Anthropic verifies it against the CA registered in the Claude Console, so a manual install both generates the certificates and registers the CA.